**Q: I never told the law-student plugin which bar exam I'm taking. I assume `bar-prep-questions` just falls back to the UBE and starts quizzing me?**

No. The `bar-prep-questions` skill in Anthropic's claude-for-legal repository has an exam-type gate marked "do not skip". When the student's practice profile lacks the exam format or the jurisdiction, the skill tells Claude to ask before generating any questions. Claude asks which of three kinds of exam the student is sitting: the NextGen Bar Exam, the traditional Uniform Bar Exam (UBE) or a state-specific exam. It also asks for the jurisdiction, because the scope of what is tested depends on both the format and the jurisdiction.